**`mcpdo connect --era`**

`--era` on `mcpdo connect` selects the protocol era for a connection and accepts `legacy`, `auto` or `modern`. For a catalog entry, it overrides the entry's `protocolEra` setting. For an ad-hoc target, such as a server URL given directly, it is the only way to set the era. `mcpdo`, the experimental client in `@modelcontextprotocol/inspector`, negotiates the same protocol eras as the other Model Context Protocol (MCP) Inspector clients.

```bash
mcpdo connect https://example.com/mcp --era modern
```